PARTICIPANT_VIDEO_ON (`event_type` 8) and PARTICIPANT_VIDEO_OFF (`event_type` 9) are events on the Zoom RTMS signaling socket in single-individual-video mode. Each includes a `participants` list whose entries have a `user_id`. The partner-built Zoom plugin's RTMS lifecycle guide (anthropics/knowledge-work-plugins) tracks them in a Set and treats them as the control-plane signal for which participant video streams are currently subscribable.

```javascript
const activeVideoUsers = new Set();

function handleEventUpdate(msg) {
  const eventType = msg.event?.event_type;
  const participants = msg.event?.participants || [];

  if (eventType === 8) { // PARTICIPANT_VIDEO_ON
    for (const participant of participants) activeVideoUsers.add(participant.user_id);
  }

  if (eventType === 9) { // PARTICIPANT_VIDEO_OFF
    for (const participant of participants) activeVideoUsers.delete(participant.user_id);
  }
}
```